**Q: I build MCP servers. What technology is behind the live apps in Claude chats, and is it proprietary?**

It's called MCP Apps, and it is open source. MCP Apps is the extension to the Model Context Protocol (MCP) that powers interactive apps, including the interactive connectors that display dashboards, task boards and design tools inside Claude conversations.

If you build your own interactive connector for Claude, it must meet additional design, security and testing requirements. On the technical side, its in-chat views will run in sandboxed iframes with strict Content Security Policies, and your server must predeclare which external domains it needs. You choose which views and actions the connector supports, and you are responsible for the content it shows.